A brand manager at a regional bank reviews a generated company summary and finds it tidy but off-brand: wrong colors, wrong typeface, and a disclaimer that isn't the bank's wording. She asks whether these are fixed.

They are defaults. The tear-sheet skill in the S&P Global plugin (Anthropic's anthropics/financial-services repository on GitHub) keeps them in a Style Configuration that a firm modifies to match its brand. Common changes it names are swapping the color palette, changing the font, and updating the disclaimer text; it notes that Calibri is standard at many banks.

The default colors she would replace are:

- Primary, navy, for the header banner background and section header text: #1F3864
- Accent, for signature section highlights: #2E75B6
- Table header row fill: #D6E4F0
- Alternating row fill: #F2F2F2
- Table borders: #CCCCCC
- Header banner text: #FFFFFF